A nightly summary or a weekly report is a recurring job, and the Claude Managed Agents beta can run an agent for it on a cron schedule. Spending is covered by deployment budgets, and both pause and auto-pause are supported. The feature to reach for is scheduled deployments, which is made up of deployments and deployment runs.